**Code review: why save outputs under ugly IDs?**

*A colleague's Python script for our self-hosted Claude Managed Agents server writes each file to `file.id` and wraps the download in `if file.downloadable:`. I'd like to drop the check and use `file.filename`. Names are unique in a session, aren't they?*

They aren't. File names in a session's list can repeat, so two outputs saved under `file.filename` in one folder can collide. Saving each one under `file.id` keeps them apart.

The check matters too. The list includes your own uploads along with the agent's outputs, and uploads can't be downloaded. For readable names, log the pairing after each save:

```python
print(f"Saved {file.filename} as {file.id}")
```